**Mixing a Bedrock guardrail with other upstream providers**

Suppose a Claude apps gateway lists an Amazon Bedrock upstream with a guardrail alongside a `provider: anthropic` upstream. Requests that go to the Anthropic upstream travel with no guardrail applied. Pair the guarded Bedrock upstream with a `mantle` upstream instead, and the gateway does not start at all. Both outcomes follow from the reach of the `guardrail` block in `gateway.yaml` (gateway server on Claude Code v2.1.281 or newer), which is limited to Bedrock upstreams.